**Q: Whose buy-in does a retailer need for an AI program, and who really decides whether it works?**

A: Anthropic's Enterprise AI Transformation Guide for Retail lists nine groups whose support is needed: executive leadership (CEO, CFO, COO), merchandising and product leadership, marketing leadership, store operations leadership, technology leadership (CIO, CTO, Chief Digital Officer), supply chain and logistics, customer service leadership, department heads in key pilot areas, and frontline staff.

On the second question, the guide points to the last group. It says frontline staff, meaning store associates, customer service representatives, category managers and digital marketers, will ultimately determine whether AI tools succeed or fail. Executives control resources and set strategic priorities, and pilot-area department heads can champion adoption within their teams.